Rafael has been asked to connect his newsroom's Claude Code plugin to an external service and wants the work laid out from start to finish.

The plugin-dev plugin's mcp-integration skill, in anthropics/claude-plugins-official, gives a nine-step workflow for adding Model Context Protocol (MCP) integration, which exposes a service's capabilities as tools:

1. Choose the server type (stdio, SSE, HTTP, ws).
2. Create `.mcp.json` at the plugin root with the configuration.
3. Use `${CLAUDE_PLUGIN_ROOT}` for all file references.
4. Document required environment variables in the README.
5. Test locally with the `/mcp` command.
6. Pre-allow MCP tools in relevant commands.
7. Handle authentication (OAuth or tokens).
8. Test error cases (connection failures, auth errors).
9. Document the MCP integration in the plugin README.

The README comes up twice: at step four for variables, and at step nine for the integration as a whole.